**What the Claude API keeps when a tool is strict**

Strict tool use is a Claude Platform feature that you turn on by adding `strict: true` to a tool definition. It makes Claude's tool inputs follow the JSON Schema given in the tool's `input_schema`. To do this, the API compiles each strict tool's schema into a grammar. The compilation runs through the same pipeline that serves structured outputs, the feature for getting validated JSON responses.

Two kinds of data pass through a strict request, and they are handled differently.

The first kind is the tool schema. It is cached temporarily, for up to 24 hours. That period is counted from the last time the schema was used, not from the first time it was sent.

The second kind is message content, meaning your prompts and Claude's responses. This content is not retained beyond the API response. There are exceptions: a model may have data retention requirements of its own, and content may be kept where that is needed to comply with law or to combat misuse.

These rules explain the feature's status under zero data retention (ZDR). Strict tool use is ZDR eligible, but the eligibility is qualified. Prompts and Claude's outputs are not stored, the JSON schema is the only thing cached, and restrictions apply to Covered Models. Because strict tools and structured outputs share one grammar pipeline, the same ZDR terms cover both, so a tool with `strict: true` has the same 24-hour schema cache limit.